**Moving to the current Sonnet without changing the base rates**

The maintainer of a real-estate listing writer has put off leaving Claude Sonnet 5. She assumes that a newer model means higher token rates or a smaller allowance for the long property files that her tool sends.

Neither assumption holds for Claude Sonnet 5.6, the current Sonnet model. Claude Sonnet 5 is a legacy model that remains available, and Anthropic recommends considering a migration to Claude Sonnet 5.6. The two models match on the numbers she cares about:

- Context window: 1M tokens on both.
- Maximum output on the synchronous Messages API: 128K tokens on both.
- Base price: $2 per million input tokens and $10 per million output tokens on both.

Her base rates and size limits therefore carry over. Other properties differ, including thinking mode and default effort, and the Claude Sonnet 5.6 migration guide covers what changes when moving from Claude Sonnet 5.